# Decision guide: is your gateway product ready to front Claude Code?

An LLM gateway forwards Claude Code's requests to a model provider. Use these questions before starting an organization-wide rollout.

**Is the product deployed?** If not, stop here and deploy it using its vendor's documentation, which is also the reference for operating it. The Claude Code rollout assumes a running gateway. From there an administrator configures it to forward what Claude Code sends, issues developer credentials, distributes the configuration through managed settings, and verifies the rollout.

**Which API format does it accept?** The format must be one that Claude Code supports. If the product serves the Anthropic Messages API at `POST /v1/messages`, as most gateways do, it matches the format that the rollout steps assume.

**Does it alter what passes through?** A gateway that drops or rewrites the `anthropic-beta` header, the `anthropic-version` header, or the request body is not ready. All three must be forwarded unchanged in both directions, since Claude Code features break without them.

**Can it route Claude model names?** Claude Code sends a name such as `claude-sonnet-4-6` with each request, and every name developers use has to map to an upstream model. Look for a model list or routing table in the gateway's configuration, which is where most products keep this mapping.

A product that passes these questions must still meet three more requirements: streaming responses without buffering, returning upstream errors unmodified, and having its path exempt from request-body inspection by a web application firewall.